**How to name keys and origins when mapping to the claude-for-manufacturing consolidated dataset**

The consolidated dataset, emitted by `data-consolidate` in the claude-for-manufacturing plugin, is also the mapping target for the `custom-connector` skill. Its contract fixes tab and column names so that a producer and a consumer cannot invent two different shapes. These steps cover keys and origin labels under contract version 6.

1. **Label the originating system.** The required `source_system` column takes `netsuite`, `infor_m3`, `cmms`, `mes_export`, `historian_export`, `qms_export`, `planning_export` or `manual`. Any CMMS connector maps to `cmms`. The value `limble` is accepted from earlier versions.

2. **Write each join key as a pair.** A key column always travels with a `_verbatim` column, and each pair is required on specific tabs:

| Pair | Required on |
|---|---|
| `part_number` / `part_number_verbatim` | Any tab keyed by part, including `inventory` |
| `production_wo` / `production_wo_verbatim` | Production tabs |
| `sales_order` / `sales_order_verbatim` | Sales tabs |
| `lot_number` / `lot_number_verbatim` | Lot and inspection tabs |
| `asset_id` / `asset_id_verbatim` | Asset, downtime and maintenance tabs |
| `supplier_id` / `supplier_id_verbatim` | `purchase_orders` |

3. **Use the exact name for maintenance work orders.** On the `maintenance_work_orders` tab the column `maintenance_wo` is required, and it is never named `work_order`.

4. **Keep the revision.** Normalization runs through a documented ladder, and rung 5 can strip a part's revision. When it does, the revision is preserved in `part_revision`, a string column that may be null and is marked "Degrades".